To reject a request, an AI security server has to send HTTP 200 with a deny verdict:

```json
{
  "action": "deny"
}
```

Going silent, redirecting, replying with an error status or sending a body that is too large or can't be parsed doesn't have that meaning, and neither does being unreachable. Inference hooks (Claude Enterprise only) class each of these as a webhook failure and hand the decision to the organization's failure handling setting, which either blocks the request or file or lets it through uninspected.